**My role has every `aws-external-anthropic` action it needs, yet Claude Platform on AWS returns a 403 `permission_error` mentioning an STS action. I never call STS. What gives?**

The Claude Platform on AWS gateway calls AWS STS for you, acting as your principal, to get a JWT that it passes along to Anthropic. Your principal therefore needs permission for two STS actions: `sts:GetWebIdentityToken` and `sts:TagGetWebIdentityToken`.

When either one is missing, the request fails with a 403 `permission_error`, no matter which `aws-external-anthropic` actions you have granted. The error message names the action that was denied, which tells you what to add. Changing the authentication method won't avoid the problem, because principals using SigV4 and principals using an API key both need the two permissions.